**Is there a limit on discounted usage bundles for an individual Claude Max subscriber?**

*I'm a heavy user on Max, and I'd like to stock up on the 30%-off bundles. How far can I go?*

There is a monthly cap. Individual subscribers on Claude Pro, Max, and Ultra can purchase up to $2000 worth of discounted usage bundles per month. A usage bundle is a pack of usage credits bought in advance, and the cap counts bundle value. Two of the $1000 bundles, at $700 each, would therefore reach it. All three individual plans share the same $2000 figure. Any usage beyond that limit is billed at standard rates, without the bundle discount.